**Quick prototype, Claude Managed Agents. Any shortcut that skips making an agent? Or should each run just make its own?**

Neither. A session requires the ID of an agent that already exists, so the order is always agent first, session second, with no exceptions for prototypes.

Making one per run is the opposite mistake. `agents.create()` is a setup step that happens once. Calling it at the top of the hot path piles up orphaned agents and adds create latency to every run. Put it in a setup script or behind a guard such as `if agent_id is None:`, persist the returned ID in a config file, environment variable or secrets manager, and have each run load that `agent_id` and call `sessions.create()`.